Dana is the only backend developer at a language-tutoring company. The founders want to offer lessons built on an open model from one provider and conversation practice built on a closed model from another. She estimates that wiring up each provider separately would eat most of her month, and a third provider is already being discussed.

The Claude Marketplace listing for Ramp Router, an AI router powered by Claude, describes a way around this. It says businesses can "reach supported open and closed models through one integration instead of building a separate connection for each provider." Dana would connect her application to Ramp Router once and reach both kinds of model through that connection. The word "supported" matters: access covers the models that Ramp Router supports, so she first checks that the founders' two picks are among them.